**Q: Reviewing a pull request that computes `scale = 1568 / max(w, h)` to mirror Claude's downscaling. Approve it?**

Request changes. That line honors the long-edge limit and ignores the visual-token limit, while Claude chooses the largest aspect-preserving size that fits both. Take a 1920x1080 screenshot on a standard-tier model (any Claude model before 4.7, with 1568 px and 1568 tokens). The pull request predicts 1568x882, which costs `ceil(1568 / 28) * ceil(882 / 28)` = 1792 tokens and is over the cap. Claude's real result is 1456x819, at 1560 tokens. The code should search for the largest size passing both checks, and it should take the limits as inputs, since Claude 4.7 and later models use 2576 px and 4784 tokens.